# Code review: an allow list paired with `bypassPermissions`

A pull request for a TypeScript agent on the Claude Agent SDK sets these options and adds a `canUseTool` callback (the function that decides calls still needing approval) to check each command:

```typescript
const options = {
  allowedTools: ["Read", "Grep"],
  disallowedTools: ["Bash(rm *)"],
  permissionMode: "bypassPermissions" as const
};
```

**Comment 1: the allow list does not limit this agent.** Under `bypassPermissions`, Claude Code also approves most calls to tools missing from `allowedTools`, shell commands and file edits among them. Blocking a specific tool in this mode is the job of `disallowedTools`.

**Comment 2: the `rm` rule is narrower than it looks.** `Bash(rm *)` leaves `Bash` available and denies commands that match `rm *` as written. That denial holds in every permission mode, `bypassPermissions` included. A command such as `/bin/rm` doesn't match, so it falls through to the permission mode.

**Comment 3: if the agent needs no shell, remove it.** A bare tool name in the deny list takes the tool's definition out of the request, which hides it from Claude instead of denying calls one at a time:

```typescript
const options = {
  allowedTools: ["Read", "Grep"],
  disallowedTools: ["Bash"],
  permissionMode: "bypassPermissions" as const
};
```

**Comment 4: the callback will miss approved calls.** Anything approved by an allow rule, by `acceptEdits` mode or by `bypassPermissions` mode skips the checks in `canUseTool`, and does so silently. Move those checks into a `PreToolUse` hook, which runs for the approved calls as well.